# Handover memo for an engineer new to dynamic workflows

Welcome to the project. Before you touch the orchestration code, here is what we depend on and what its release status is.

Our agent runs on Claude Managed Agents and uses dynamic workflows. We describe a job that is too large for one conversation, and the agent writes a workflow: a program that starts many agents, collects what each returns, and combines the results. One execution of that program is a workflow run. The server carries it out in the background while we follow it on the session's event stream.

You'll see the string `managed-agents-2026-04-01` in our configuration. It is a beta header, and dynamic workflows need it. Beta headers are the mechanism Claude Platform uses to open experimental features and new model capabilities to developers ahead of their arrival in the standard API. Leave it in place.

Expect people to ask whether a particular model gets us out of beta. None does. The status is beta for `claude-haiku-5-5`, for `claude-sonnet-5-6`, for `claude-opus-5-6` and for every other model.

You may also be asked where else this could be deployed. We call the Claude API today, and two more platforms support the feature: Claude Platform on AWS, and Claude Models on Google Cloud (Anthropic managed). Each of the three lists dynamic workflows as beta, so a move between them would not alter the release status that we report to other teams.